An inaccurate system clock is worth ruling out when Claude Code asks you to sign in over and over, because validating the OAuth token relies on timestamps being right. A single prompt after a session has a simpler likely explanation: the token may have expired. To authenticate again and continue working in Claude Code, run the `/login` command.